A data engineer at a travel site downloads the output of a bulk hotel-review analysis from Claude and feeds it to a JSON parser as one document. The parser complains about extra content after the first line.

Results from the Message Batches API are in `.jsonl` format. Every line is its own valid JSON object and describes the result of a single request in the batch, so the file should be parsed line by line. A line has this shape, with the message contents shortened here:

```jsonl
{"custom_id":"my-first-request","result":{"type":"succeeded","message":{...}}}
```

The `custom_id` names the request, `result.type` gives the outcome, and a successful result holds `message` with fields such as `content`, `stop_reason` and `usage`. When writing the parser, she should also know that batch results use the API version of the request that created the batch.